A retailer's Go script fetches each Slack channel and its workspace, then merges their Claude settings by hand to work out which ones are in force. It cannot explain many of the `null` values.

The Claude Tag API (beta, Claude Enterprise organizations only) can do that merge. Every `GET` request returning channels or workspaces accepts the `include_inherited` query parameter, named `IncludeInherited` in Go and C# and `includeInherited` in Java and PHP.

The default is `false`. The `settings` object then contains just what the channel or workspace stores, and each setting it doesn't store is `null`. With `true`, `settings` contains the values that apply once inheritance is resolved, so `enabled` and `guest_policy` always have a non-null value.

The retailer can set `IncludeInherited` to `true` for its report and delete the merge logic, keeping `false` for views of each channel's own overrides.